A youth soccer league's scheduling assistant sends quick questions to Claude Opus 5 and harder ones to Claude Opus 5.6, both on the Claude API. After a coach corrects an old message, only some requests are rejected, and the developer wants the rule.

The rejections come from the prefix check, which fails when `system`, `tools`, or messages ahead of a thinking block have changed. Two conditions must both hold for it to apply. A model with preserved thinking must have produced the block, and the request must go to one of those models. Claude Opus 5.6 is such a model and by default returns a 400 error on failure. On the Claude API, Claude Opus 5 doesn't run the check, and thinking blocks from Claude Opus 5 aren't covered by it.

Appending the coach's correction as a new final message avoids the failure.